An engineer at a hotel chain has been handed an ID, a domain, and two tokens so that Claude can reach internal documentation and search tools. He is unsure which of the four belong in the configuration file.

For an MCP tunnel in Claude Enterprise installed with Helm, `values.yaml` contains no token. It holds the tunnel ID, the tunnel domain, and the routes, which map names to internal server URLs. For the tokens, it gives only the names of Kubernetes Secrets. This example uses the setup token option for certificates:

```yaml
tunnel:
  id: tnl_01...
  domain: abc123.tunnel.anthropic.com
  connectTokenSecret: tunnel-connect
certificates:
  setupTokenSecret: tunnel-setup
gateway:
  config:
    routes:
      docs: http://docs-mcp.example.corp:8080
      search: http://10.0.12.7:9000
```

He substitutes his own ID, domain, and routes. The connect token itself goes into the `tunnel-connect` Secret, and the setup token goes into `tunnel-setup`.